**Zoom Virtual Agent, Android WebView. Where do link rules go?**

In `shouldOverrideUrlLoading`. The `virtual-agent/android` skill of the partner-built Zoom plugin, found in Anthropic's knowledge-work-plugins repository, says that an Android app embedding Zoom Virtual Agent applies its URL policy, meaning its rules for how URLs are handled, through that method.

The skill also names multi-window callbacks as part of applying the policy, and it marks those as optional. Its wording is: "Apply URL policy via `shouldOverrideUrlLoading` and optional multi-window callbacks." This is the fourth and last item in the skill's integration model, after hosting the campaign URL, injecting runtime context and registering the JavaScript bridge.